The Rocket Lawyer plugin for Claude supports contract review in two stages, according to its Claude marketplace listing. First, the user uploads a contract and asks Claude to flag anything that looks risky. Second, if the user wants a second opinion from an attorney, Claude can escalate straight to "that same attorney", meaning the Rocket Lawyer attorney matched to the user in their jurisdiction.